# On-call runbook: confirming that a CMEK fix worked

Use this after someone re-enables a customer-managed encryption key (CMEK) or restores Anthropic's access to it in your key management service (KMS). It assumes an `external_key.failed` event from organization webhooks, a beta feature of the Claude API.

**Step 1: Acknowledge.** The endpoint returns `2xx` before any investigation begins. The same order applies to `external_key.recovered`.

**Step 2: Validate.** Take `data.id` from the event and send it with an Admin API key or an `org:admin` token:

```http
POST /v1/organizations/external_keys/ekey_011CZkZFr7KpXc4nMgSvQh3w/validate
```

**Step 3: Branch on `status`.**

- `failure` with an `error` message that says to try again: follow the message, then rerun step 2.
- `failure` with a different message: move to CMEK troubleshooting.
- `success`: continue. Validation exercises one workspace at most, and the KMS might still refuse the rest, for example under an AWS key policy that lists workspaces.

**Step 4: Build the workspace list.** List workspaces with `include_default=true` and keep every one whose `external_key_id` holds the key's ID.

**Step 5: Probe.** Send one Messages API request per workspace, each with an API key that can act there.

**Step 6: Distrust early successes.** Requests can keep succeeding for up to 1 hour after a key stops working. A passing probe therefore has two readings: the key works, or it broke less than an hour ago. Send the probe again an hour after `external_key.failed`.

**Closing the ticket.** Repeat steps 2 through 6 after each fix and close on those results. Do not hold the ticket open for `external_key.recovered`, because that event might never be delivered.